**Our admin added Snowflake this morning, but in the long thread we've had going since last week, Claude isn't using it. Do we have to abandon the thread?**

No, you can keep it. In Claude Tag, new threads pick up a newly added Snowflake connector automatically, while an existing thread needs a nudge: ask Claude to use the service by name. For example:

```text
@Claude use Snowflake to get last week's order totals
```

This assumes the connector is on in that channel. If you're unsure, open a new thread there and ask `@Claude what can you access from this channel?`. Snowflake appears in the list once the connector is live.